**Same directory or separate GitHub repository**

The location of a plugin's files decides how you list it in a Claude Code marketplace. When they are kept in the marketplace directory, the entry's `source` in `marketplace.json` is a plain string such as `"./plugins/my-first-plugin"`, which is a relative path source. When the plugin has a GitHub repository to itself, the value becomes an object with a `repo` field, and its type is `github`:

```json
{
  "name": "my-first-plugin",
  "source": { "source": "github", "repo": "your-org/my-first-plugin" }
}
```